**Q: Can I flag the cost rows that a customer covered entirely? If so, how far can I trust the flag?**

You can, by inference. The Usage and Cost Analytics API has no field that names the payer and no filter on who paid. Under Linked billing (part of the Claude Platform OAuth beta), compare two fields on the cost endpoint: `list_amount` is the list price regardless of payer, while `amount` is 0 for customer-paid requests and your cost for requests that you pay for.

Flag a row when `amount` is 0 and `list_amount` is above 0. That pattern usually means the customer paid for the whole row. It's an indication and not a guarantee, so label the flag as inferred in your reports.